The message "failed to serialize structured content", followed by the underlying error, is what the example Rust Model Context Protocol (MCP) weather server produces when a tool's data cannot be turned into JSON. This case leaves the function as an `Err`, and no `CallToolResult` is built. The error value comes from the `rmcp` crate's `ErrorData::internal_error`, applied through `map_err` to the value named `structured`:

```rust
serde_json::to_value(structured).map_err(|e| {
    ErrorData::internal_error(format!("failed to serialize structured content: {e}"), None)
})?;
```